# Case study: onboarding an EFS customer who buys API access and holds its own bucket

Harbor Labs is a hypothetical customer of a platform that offers Claude with Enterprise Frontier Safeguards (EFS). It has a direct agreement with the platform, buys API access from it, and holds its own key and bucket. Each of those details shapes a step.

**Eligibility.** The platform has criteria that Anthropic approved in writing, so it applies them before turning to Anthropic's eligibility list. Harbor Labs matches the list and has nothing to complete with Anthropic. Had the match failed, the next move would have been a question to the Anthropic account team.

**Profile.** An Organization Admin could normally create and mark a user profile in the Claude Console. This customer is the exception: API access requires `access_type` (`accessType` in Java and PHP, `AccessType` in C# and Go), which the Console can't set. Harbor Labs has no profile yet, so an engineer creates and marks one in a single API request, an option the API offers. Marking on its own uses the same request as for zero data retention (ZDR). The user profile ID goes into the platform's customer record.

**Decision.** The Console would reveal only **Pending** or **Rejected**, never an approval, so the engineer calls `GET /v1/user_profiles/{id}` with the Python SDK and looks at `programs.efs`:

```python
import anthropic

client = anthropic.Anthropic()

profile = client.user_profiles.retrieve(profile_id)

print(profile.programs)
```

**Storage.** With the wait for approval over, the platform sets up Harbor Labs' bucket and key, a step that applies because the customer holds both.